Lucía manages a portfolio that mixes household names with small companies few colleagues have heard of. She is bored when a summary explains what a giant does, and lost when it skips the basics on an obscure firm.

The Equity Research Tear Sheet in the S&P Global plugin's tear-sheet skill (anthropics/financial-services on GitHub) handles the two cases differently in its Business Description. For well-known, widely covered companies, Claude is told to assume the analyst knows the basic business and to lead with what is changing: strategic pivots, portfolio reshaping and new growth vectors, rather than a Wikipedia-style overview. The skill's example for a Fortune 500 company reads: "Reshaping its portfolio toward higher-margin data and analytics businesses, with a pending Mobility spin-off and aggressive AI investment through its Kensho subsidiary."

For lesser-known companies, a brief "what they do" sentence is appropriate before the thesis-relevant dynamics.